**Four settings of `tool_choice`**

`tool_choice` is a Claude Messages API request parameter, spelled `toolChoice` in the Java and PHP SDKs and `ToolChoice` in the C# and Go SDKs. It accepts four types. `auto` leaves the decision about calling a tool to Claude. `any` requires a call to some tool, which Claude selects. `tool` requires a call to the tool that you name. `none` prevents tool calls. The two forcing types, `any` and `tool`, return a 400 error on Claude Fable 5.2 and 5.1, Claude Mythos 5.2 and 5.1, Claude Opus 5.6 and 5.5, and Claude Sonnet 5.6 and 5.5.